The UI Theme Designer plugin, listed in the Claude plugin marketplace for coding agents, bundles two skills. The first gives how-to and conceptual answers about UI theme designer on BTP. The second handles questions about the SAP Design System and SAP Fiori design tokens. One skill is therefore about the UI theme designer tool, and the other is about the design system and its tokens.